After a proxy migration, a web developer finds that Claude Desktop opens and chats as usual, yet Claude in Chrome no longer works. Her organization has IP allowlisting enabled for Claude.

This partial failure points to `bridge.claudeusercontent.com`. Anthropic checks connections to that host against the organization's IP allowlist, going by the address that they arrive from. When the proxy sends traffic for the host out through an address that isn't on the allowlist, Claude in Chrome and the other features that connect through the bridge stop working, and the rest of the app carries on.

She asks the network team to route `bridge.claudeusercontent.com` through the same proxy egress as `claude.ai` and `api.anthropic.com`. Failing that, they can allowlist the host's egress address, but only if it's dedicated to the organization.